The single-agent-loop skill in Anthropic's single agent loop kit stops at the same points every time it runs in Claude Code: after the audit, before any paid run, after the baseline, and after each change. A stop is a short check-in covering what the skill found, what it recommends and one question for the user. When the stop comes before a paid run, the check-in also includes a token estimate.